**Q: If I switch on Enterprise Frontier Safeguards, can I limit it to one model or only certain API calls?**

Not within a single workspace. Enterprise Frontier Safeguards (EFS), which is in beta, is a workspace-level setting on Claude Platform on AWS. Once you turn it on for a workspace, it covers every request sent there, whichever model the request calls.

The way to split traffic is to split workspaces. Send the traffic that should use EFS to a workspace where it is on, and send everything else to a different workspace. One limit affects that layout: the Default Workspace can't use EFS at all, so the EFS traffic has to go to some other workspace.